**Blocking bypass permissions mode in Claude Code**

The way to block Claude Code's bypass permissions mode is to give the key `permissions.disableBypassPermissionsMode` the value `disable` in Claude Code's managed settings. Someone reviewing an organization through the Compliance API may find a false value that looks like proof of a block, but it is not one. That value belongs to a former admin setting for the mode, named `claude_code_desktop_bypass_permissions_enabled` in the Get effective organization settings response, and the mode may remain unblocked while it reads false.